**Headers on `events/list` over Streamable HTTP**

`events/list` is the method an MCP client uses to get a server's event types in the Events extension proposal, SEP-3415 (created 2026-10-05). Its request has no `params.name`, so on the Streamable HTTP transport it carries no `Mcp-Name` header, the header that holds the event name on other events methods. It does still carry `Mcp-Method`, which every request sets to its JSON-RPC method name:

```http
POST /mcp HTTP/1.1
Mcp-Method: events/list
```